**Q: I remember reading that Claude's ability to operate my screen is in beta. Correct? And what else can it reach?**

Correct. Anthropic's Claude product overview marks computer use, the feature that lets Claude see and use your screen, as beta. It lists four other kinds of tool access. Web search finds current information. Connected apps link Claude to the apps you already use, including interactive MCP (Model Context Protocol) apps. Files and folders access lets Claude work with what is already on your desktop. Browser use lets it browse and act on the web, through Claude in Chrome and the built-in browser. Of those five entries, computer use is the only one that the overview labels beta.